After two weeks at a trade fair, Hamid, a purchasing manager for a furniture retailer, returns to a full inbox, a crowded calendar and long message threads. He worries that colleagues asked him for things that never reached his task list, and that new supplier names have appeared which Claude has not yet learned.

He uses the Productivity plugin for Claude, and the fitting command is:

```
/update --comprehensive
```

This runs a deep scan of email, calendar and chat with two purposes: to surface missed todos and to suggest new memories. The first covers the requests Hamid may have overlooked, and the second concerns the plugin's workplace memory of his people, projects and terminology. Without the `--comprehensive` flag, `/update` does a quick triage of stale items and checks for memory gaps. Email, calendar and chat are connected to the plugin via MCP.